Amara leads support engineering at a company that records Zoom meetings for customers. A ticket reads only "recording doesn't work," and before she takes it to Claude she wonders what details to collect.

The debug-zoom-integration skill, part of the partner-built Zoom plugin in anthropics/knowledge-work-plugins, tells Claude to request five kinds of evidence from the user:

- Exact error text
- Platform and SDK/runtime
- Relevant request or payload sample
- What worked versus what failed
- Whether the issue is reproducible or intermittent

Amara can gather these ahead of time. She copies the error word for word, notes which platform and SDK or runtime the recorder uses, and saves a sample of the request or payload involved. She also writes down which steps succeeded and which failed, and whether the failure can be repeated or only shows up sometimes. The skill's goal is to isolate the failing layer before proposing a fix.